On a managed Kubernetes distribution whose Service CIDR falls outside the standard private ranges, pointing an MCP tunnel at in-cluster Services takes one extra setting: `gateway.config.upstream.allowed_ips`. This applies to both install paths of Anthropic's Helm chart version 2.1.0, and MCP tunnels on Claude Platform are in research preview. The upstream MCP servers themselves are listed separately, each as a route name paired with a URL, and that map is `gateway.config.routes`:

```yaml
gateway:
  config:
    routes:
      docs: http://docs-mcp.internal:8080
```